**Wedding toasts that stop before the punchline**

Some of the speeches from a toast-writing app break off mid-sentence. The developer had measured the longest speech and set `max_tokens`, the request's output limit, just above it, as they had for requests without thinking. Now the app calls Claude Sonnet 5.5, the response shows no reasoning text, and the visible toast is shorter than the limit.

The missing tokens went to thinking. On Claude Sonnet 5.5, thinking counts toward `max_tokens` even when the thinking content isn't returned. A limit sized for a request without thinking can therefore cut the reply off.

The fix is to size `max_tokens` for both parts: the thinking and the full toast. If the developer also wants less thinking, lowering the effort level, which controls how much the model thinks, is the reliable way to get it.